The owner of a home goods shop is nervous about launching a chat assistant. She imagines it misreading "that looks nice" as a purchase and billing a customer's card for a sofa.

Anthropic's guide to the anatomy of effective commerce agents (September 2, 2026) sets the rule "the model stages; a person or a policy applies." No model tool call moves money or changes the business. Order placement, payments, refunds, price changes, and campaign launches all end in an action controlled by the harness, the application code around the model.

On the consumer side the protection is structural. The checkout tool renders the cart with a button to place the order, and the backend interface the agent calls has no charge method at all. In the sofa case, the agent can show the cart, and the order waits on that button.